**Q: Every state puts its Medicaid billing policy in a provider manual, right?**

No. The state Medicaid scrape checklist (`STATES.md`) in the fraud-detection skill of Anthropic's anthropics/healthcare repository lists several states whose provider policy takes the form of administrative rules. Oregon has no provider manual at all, and its policy is the OAR Chapter 410 divisions, published as HTML on secure.sos.state.or.us. Oklahoma's policy is OAC 317 Chapter 30, about 85 per-specialty HTML Parts, with a Provider Billing Manual PDF alongside. Kentucky combines the two formats: per-provider-type sub-pages lead to Provider Type Summary PDFs, paired with the 907 KAR regulations in HTML. The checklist records Oklahoma and Kentucky as reachable by curl with no login, while Oregon works with curl when a user agent is set.